A monitoring script at Kwame's agency has started showing blank tunnel details. The script predates him and still uses the older organization-level lookup. He wants to take the script out of the picture and send the same request by hand from a terminal.

The lookup is Get Tunnel, a deprecated beta endpoint of Anthropic's Admin API that retrieves one MCP tunnel by ID. With `TUNNEL_ID` and `ANTHROPIC_API_KEY` set in his shell, the request is:

```bash
curl https://api.anthropic.com/v1/organizations/tunnels/$TUNNEL_ID \
    -H 'anthropic-version: 2026-10-21' \
    -H 'anthropic-beta: mcp-tunnels-2026-05-19' \
    -H "Authorization: Bearer $ANTHROPIC_API_KEY"
```

The tunnel ID goes in the path, the beta header is `mcp-tunnels-2026-05-19`, and the credential is sent as a bearer value in the `Authorization` header. Existing integrations use the `org:manage_tunnels` scope here. This call works only during the migration window, after which the endpoint will be removed in favor of `/v1/tunnels` on the Claude API.